To work with items in a Craft.io backlog, Claude has tools whose names describe the action. Creating is covered by `create_item` and `bulk_create_items`, reading by `get_item` and `list_items`, updating by `bulk_update_items`, deleting by `delete_item` and commenting by `add_item_comment`. All of them belong to the Craft.io MCP server, the Model Context Protocol connection between Claude and the Craft.io product management platform.